Consequences is one of the headings in the Architecture Decision Record (ADR) template used by `/architecture`, a skill in the Engineering plugin of Anthropic's anthropics/knowledge-work-plugins repository. It records three things about a decision: what becomes easier, what becomes harder, and what the team will need to revisit. The template writes them as bullets:

```markdown
## Consequences
- [What becomes easier]
- [What becomes harder]
- [What we'll need to revisit]
```